Feature toggles keep piling up in a meditation app's Python prompt builder, and with each new one the share of reused prompt drops.

```python
system = BASE_GUIDE
if sleep_mode: system += SLEEP_NOTES
if beginner: system += BEGINNER_NOTES
if short_session: system += SHORT_NOTES
```

Prompt caching on the Claude API keys its entries on the exact bytes of the prefix up to a `cache_control` breakpoint. With conditional system sections, every combination of flags is a distinct prefix. Three on/off flags allow eight versions, and each version has to be written to the cache separately before it can be read.

Keeping the system prompt frozen at `BASE_GUIDE`, with `"cache_control": {"type": "ephemeral"}` on that block, gives all users one prefix. The flag-dependent notes move after the last breakpoint, into `messages`: as a `{"role": "system", ...}` message where supported, or otherwise as text in a user message.